**The MCP connector status card in the Claude developer portal**

The status card sits at the top of an MCP connector's page in the Claude directory's developer portal. It shows the status, one sentence about it, and the next step when there is one. A connector's status is **Draft**, **In review**, **Changes requested**, **Not approved**, **Approved** or **Published**. A submission doesn't pass through every one of these.